An online shop wants its catalog-writing agent to run without a spending limit during a seasonal rush, then return to a limit afterward. The developer hesitates, having learned earlier that a session whose limit was removed could never get one back.

That one-way rule in Claude Managed Agents (beta) applies to a session's budget. A deployment behaves differently: its budget can be cleared and set again later. Clearing means updating the deployment with this field:

```json
{ "budget": null }
```

The SDK and CLI spellings are `budget=None` in Python, `budget: null` in TypeScript, `budget: nil` in Ruby, `.budget(Optional.empty())` in Java, `Budget = null` in C#, and `--budget null` in the CLI.

After the rush, the developer updates the deployment with a `budget` object again. Each change affects sessions the deployment starts afterward, not those already running.